A developer on a language-tutoring app has just created a second Claude key and wants to try it on one command. His workaround is clumsy: edit the shell startup file, reload, run the command, then restore the old value.

The `ant` CLI, Anthropic's command-line tool for the Claude API, has a flag for this case. It normally takes the key from the `ANTHROPIC_API_KEY` environment variable. Adding `--api-key-stdin` and piping a key into the command overrides that key for a single run.

```bash
cat new-key.txt | ant models list --api-key-stdin
```

Here `new-key.txt` is his own file holding the second key. Because the override covers just that run, his saved `ANTHROPIC_API_KEY` stays as it is, and the startup file needs no edit and no cleanup afterwards.